User approval comes before any markup is placed when Claude annotates a PDF in the pdf-viewer plugin from anthropics/knowledge-work-plugins. Claude is told to open the file through `display_pdf`, read the pertinent pages through `get_text` and describe the planned batch first. Only after the user agrees do `add_annotations` and `get_screenshot` run. Rounds of edits follow, ending with a reminder about downloading the marked-up copy from the viewer toolbar. The view-pdf skill names this sequence collaborative annotation.